Progressive disclosure is the way Claude skills load their content in three stages to optimize token usage. Stage one is metadata, meaning the skill's name and description, which is always visible. Stage two is the instructions, which load when the skill is relevant. Stage three is resources, meaning scripts and files, which load as needed during execution.